Owen, a content manager, has just answered Claude's last question about tailoring the Marketing plugin. He wants to check the result before relying on it, and he is wondering which folder on his laptop it will end up in.

At the end of a plugin customize session, Claude shows a summary of what changed, along with the plugin as a file card in the conversation. A plugin is a folder of plain-text instruction files, so Owen can click through any of them and read exactly what a skill will do.

When he's satisfied, he clicks **Save plugin** to add it to his account. He doesn't need to pick a laptop folder, because plugins added in Claude on the web or in Claude Desktop are saved to the account, not to the computer.